`vault_ids` takes a list in the Python SDK, even when a single vault is involved. Passed to `client.beta.sessions.create`, it lets a Claude Managed Agents (beta) session attach one vault or several. A vault is the object holding credentials for the Model Context Protocol (MCP) server URLs that the agent declared in its `mcp_servers`. With one vault already created and stored in `vault`, the call looks like this:

```python
session = client.beta.sessions.create(
    agent=agent.id,
    environment_id=environment.id,
    async_tools={"type": "enabled"},
    vault_ids=[vault.id],
)
```